For a plant-care chatbot, the rule "use metric units" was lost along with the summarized turns. Putting it back immediately below the summary looks tidy, but that spot breaks the thinking in the turns that were kept.

On-demand compaction on the Claude API (beta `compact-2026-09-04`) has a set place for re-declared instructions and tool changes. They go in a `role: "system"` message on the first request that adopts the `compaction` block, directly after that request's new `user` turn, which itself follows the kept turns. In Python:

```python
messages = (
    [{"role": "assistant", "content": [block]}]
    + kept_turns
    + [new_user_turn]
    + [system_message]  # role: "system", restating the metric rule
)
```

Leave the system message at that position on all later requests. Nothing with `role: "system"` belongs between the block and `kept_turns`.